The Zoom webhook secret, the Secret Token held in `ZOOM_WEBHOOK_SECRET`, comes with a storage rule in the webhooks reference of the Zoom plugin, a partner-built Claude plugin in anthropics/knowledge-work-plugins. The rule reads: "Keep webhook secret in server-side secret storage only." The secret it covers is the one used for HMAC signature verification of webhook payloads.